**Q: New admin here. How do I change which websites Claude may visit when it browses for our staff?**

On a Team or Enterprise plan, you edit the site allowlist and blocklist in your organization's settings. Go to **Organization settings > Capabilities**, find **Browser access**, and select **Manage site permissions**.

Some layouts don't show **Browser access**. In that case, open **Organization settings > Claude in Chrome** and look under **Site permissions**, where the same lists are kept. Although that page carries the extension's name, the lists aren't limited to it: they govern the Claude in Chrome extension and the built-in browser in Claude Desktop alike.